A fallback model may reject a setting from the refused Claude API request. For most fallback credit tokens (beta), no valid redeeming retry then exists unless the setting is effort or speed, and the request should be resent without the token. One kind of token allows a rejected `thinking`, `output_config.task_budget` or `output_config.effort` to be dropped, with no replacement value put in its place. That token comes from a request sent with `server-side-fallback-2026-07-01`.